Tidiness backfired for the developer of a freight-tracking agent. The agent was set up to drop old shipment lookups after nearly every step, and although the conversation stayed short, the cost per session rose.

The feature in play is context editing on the Claude API, which clears stale tool results. Each clear costs a cache write. The prompt cache is a byte-exact prefix match, so a change invalidates everything after it, and that part is written again instead of read. A write to the 5-minute cache costs 1.25x the input price, whereas a read costs a small fraction of the input price, with the fraction depending on the model.

The remedy is to clear in a few large batches instead of often, letting stale lookups pile up between clears. Cache diagnostics can confirm whether the cached prefix survives.